# How to prepare a long-running tool agent for Claude Opus 5.6

These steps cover Messages API agents that run many tool calls. Each one addresses a behavior that can cause trouble even though the request succeeds.

**1. Leave room for compaction summaries.** Compaction is a beta feature that produces a summary of the conversation. Claude Opus 5.6 writes long ones, and a small `max_tokens` can truncate the summary or leave it out. Any request that can compact needs a limit of 16,000 or more, and 64,000 or more when effort is `xhigh` or `max`:

```json
{
  "model": "claude-opus-5-6",
  "max_tokens": 64000,
  "output_config": { "effort": "xhigh" },
  "messages": [{ "role": "user", "content": "..." }]
}
```

The example shows only the limit and the effort level, and omits the compaction settings. The limit is named `maxTokens` in the Java and PHP SDKs and `MaxTokens` in C# and Go.

**2. Protect tool results from context editing.** Context editing, also in beta, clears tool results. Claude 5.5 and earlier models are warned before that happens, while Claude Opus 5.6 receives no warning. Test whether the agent stores what it needs beforehand, for example with the memory tool. If it fails to, add the tools that return those results to the `exclude_tools` option.

**3. Introduce text in system messages.** When a system message directly follows tool results, Claude Opus 5.6 might disregard content like a decision or a handoff note. Begin the message with a line that presents the text, such as "The following is a handoff note from the previous agent."

**4. Allow for turns with no text.** An agent may reply through a tool, for instance one that messages the user. After that tool's result comes back, the Claude Opus 5.6 response might contain no `text` block, so confirm that one is present before reading it.